# Decision guide: which follow-up to send Claude during a literature review

After Claude has searched PubMed and built a research roadmap (a prioritized reading guide for your review), what you notice while reading determines the next prompt.

**You think you see a trend.** Ask Claude to validate the claim against your full set of papers. Claude analyzes whether the pattern is real or coincidental and points out exceptions and contradictions.

> I want to say most recent studies focus on X while older ones focused on Y. Does this hold across these papers, or are there contradictions? Help me understand why or why not, and flag any papers that contradict this pattern.

**Two papers disagree.** Claude can investigate the reason for the conflict and look for further sources that could explain or settle it.

> Paper A claims [finding] while Paper B claims the opposite. Analyze why they contradict and search for other papers that might resolve or explain this contradiction.

**Something is missing.** When a mechanism, population or intervention is poorly covered, request a targeted search, an evaluation, and an update to the roadmap.

> I'm seeing a gap in my coverage of [specific mechanism/population/intervention]. Search PubMed for papers specifically addressing this, evaluate them, and add the most relevant ones to my roadmap. Where do they fit in my reading sequence?

**You plan to quote a paper.** Here a prompt covers only part of the job. Claude can locate the relevant passage quickly, but any quote that is central to your argument should be double-checked against the original paper before you submit your work, and you should confirm the exact wording yourself.